Rosa manages a chain of three bakeries, and most mornings someone asks her a question whose answer already sits in the company's Trainual account: how a process works, what the team's goals are, how an employee's last review went. She uses Claude for other work and wonders whether it can look these things up for her.

It can, through Trainual, a plugin listed on the Claude marketplace. The plugin connects Trainual to Claude so that users can search their company's training, operations, and performance data. The listing sums it up in one line: "Search your training, operations, and performance data."

To set it up, Rosa opens the Trainual listing on the Claude marketplace and selects "Add to Claude". What she can reach through Claude follows her Trainual permissions.